Two agents share a budget at a film production company. One juggles dozens of tools for shoots, crews and deadlines. The other answers cast questions with a lookup or two per turn. The developer wants evidence before letting Claude script either.

Anthropic's internal evaluations of programmatic tool calling, run on a production Claude model, cover both shapes. The feature has Claude call tools from code in a code execution container. On a 75-tool project-management agent benchmark, billed input tokens fell by roughly 38 percent and task accuracy did not change. On τ²-bench, which spans airline, retail and telecom domains with one or two sequential tool calls per turn, scores stayed the same and cost rose roughly 8 percent.

Sequential single-call workflows do not benefit, so the production agent is the candidate. On the Claude API it needs code execution tool version `code_execution_20260120` or later and a supporting model such as `claude-opus-5`.